# Code review: building a fallback credit retry in Python

A pull request adds a helper that retries a refused Claude Messages API request on a fallback model and redeems the refusal's fallback credit token (beta `fallback-credit-2026-07-01`). The helper works on the request body as a Python dict.

```python
def build_retry(refused, token, fallback_model):
    retry = dict(refused)
    retry["model"] = fallback_model
    retry["system"] = "Answer briefly."
    retry["speed"] = "fast"
    retry["fallback_credit_token"] = token
    return retry
```

**Blocking: `system` is rewritten.** The retry has to match the refused request on `system`, `messages`, `tools`, `tool_choice`, `thinking`, `cache_control`, `output_config`, `mcp_servers`, `context_management` and `container`. The fields free to differ are `model`, `max_tokens`, `stop_sequences`, `stream`, `metadata` and `service_tier`.

**Blocking: `speed` is added.** A retry may drop `speed: "fast"` but may not introduce it. An original value can remain only if the fallback model has fast mode.

**Blocking: `fallbacks` is copied through.** The retry must not contain that field.

```python
def build_retry(refused, token, fallback_model, fallback_has_fast_mode):
    retry = dict(refused)
    retry["model"] = fallback_model
    retry.pop("fallbacks", None)
    if not fallback_has_fast_mode:
        retry.pop("speed", None)
    retry["fallback_credit_token"] = token
    return retry
```

**Approved: `messages` passes through untouched.** Please don't add a filter for `thinking`, `redacted_thinking` or `connector_text` blocks in earlier turns. They must stay, and the API deals with them.

**Note on serialization.** Byte-identical JSON isn't required. The comparison runs on parsed requests, so whitespace and key order are ignored.

**Note on `thinking`.** A refused request with no `thinking` field allows the retry to send `{"type": "disabled"}`. That option disappears if the retry also omits a field that the fallback model rejects, which tokens from `server-side-fallback-2026-07-01` requests permit.